**Q: What exactly happens if my srt config asks for localhost access on Windows but the machine wasn't installed that way, or the reverse?**

The session does not start, in either direction. Anthropic Sandbox Runtime (srt) on Windows (alpha) compares `network.allowLocalBinding` with the loopback mode that the machine was installed with, and a mismatch surfaces in three places. In the library, `initialize()` rejects with a `WindowsSandboxError` whose code is `wfp_loopback_mismatch`. On the command line, `srt-win exec` exits 19 with the same code on its error line and launches nothing. The dependency check reports the mismatch as an error when it is given the configuration. Each of the three names the one install command to run.